**Q: One of my MCP tools runs a hundred steps. How can it report how far along it is?**

Use progress notifications. The client sends a `progressToken` in the request's `_meta`, and the server emits notifications against that token. If no token arrives, the server silently skips them. The `build-mcp-server` skill's server-capabilities reference (Anthropic's `mcp-server-dev` plugin) shows a TypeScript handler reading `extra._meta?.progressToken` and sending `notifications/progress` only when it is defined:

```typescript
const token = extra._meta?.progressToken;
for (let i = 0; i < 100; i++) {
  if (token !== undefined) {
    await extra.sendNotification({
      method: "notifications/progress",
      params: { progressToken: token, progress: i, total: 100, message: `Step ${i}` },
    });
  }
  await doStep(i);
}
```

Inside the equivalent Python loop, the call is:

```python
await ctx.report_progress(progress=i, total=100, message=f"Step {i}")
```